Claude Academy encourages learners to ask which tasks should be delegated to AI in the first place and which should stay with them. Anthropic holds that a user's conversation with an agent is critical, and that the moments surrounding AI use are just as important. It gives two examples. A person may want to draft the sensitive parts of a memo and leave the summary slides to AI, or may want Claude's help with exploratory data analysis while doing the final checks personally.